# Session-start checklist for a computer use agent

Use this list before each session of a long-running agent that drives a desktop through the Claude API's computer use toolset, `computer_toolset_20260801`, with a supported model such as Claude Opus 5.5.

- [ ] **End-to-end verification is the first job.** When an agent's work spans multiple sessions, checking only after implementation isn't sufficient. Run the verification at the beginning of every session, because checks made in a browser expose regressions left by prior sessions that code-level review alone misses.

- [ ] **Login details are wrapped in XML tags.** If the task needs a sign-in, the username and password belong in the prompt inside tags such as `<robot_credentials>`.

- [ ] **The login risk has been reviewed.** Prompt injection is more likely to lead to bad outcomes when computer use runs in applications that require login. Read Anthropic's guidance on mitigating jailbreaks and prompt injections before supplying credentials.

- [ ] **Text precedes the image.** In any user turn that carries a screenshot, the `content` array lists the instruction first and the screenshot second. Describing the target ahead of the image improves click accuracy.

- [ ] **Questions about fine detail name their target.** The `zoom` action inspects part of the screen at full resolution. Claude Opus 5.5 and other models with this action use it when asked about text or controls too small to read in the default screenshot, such as tab titles, line numbers, button labels, status-bar text, or file names in a sidebar. If zooms aren't happening, ask "What does the status bar say?" instead of "What's on the screen?"